**Tracing a 400 error in a freshly upgraded Java service**

A Java service that summarizes support tickets is pointed at a Claude 4.7 model, and the Claude API starts returning 400 errors. One thing to check is whether the request still sets a thinking budget from an earlier generation. In the Java SDK that setting is `budgetTokens`, the same spelling PHP uses. C# and Go call it `BudgetTokens`, and its base name is `budget_tokens`. Models from Claude 4.7 onward refuse the setting, so a forgotten line that sets it is enough to explain the error.